Paying month by month or paying for a year are both possible when you subscribe to Claude as an individual. The question comes up partway through checkout at claude.ai/upgrade, between the "Get Pro plan" click and the payment form. New users and existing free users face the same monthly or annual choice when they sign up for the Claude Pro plan.